**Q: I'm hiring for the first time and want to try the LinkedIn Hiring Pro plugin in Claude. I assume I need to show up with a finished job description and paste it in. Is that right?**

No, Claude writes the description for you. With LinkedIn Hiring Pro, the Claude marketplace plugin that helps eligible LinkedIn members post one free job, your part is to share or confirm seven details about the role: the job title, company, location, workplace type, employment type, responsibilities, and skills. From those details, Claude drafts a clear job description. The draft is not published at that point. LinkedIn next opens an interactive review of the complete job, where you decide whether to post it.